**Starting the entertainment demo of anthropics/commerce-agents one piece at a time**

Someone who prefers not to use the demo launcher script can bring up ACME Tickets part by part. The first step is `npm ci` inside `examples/`. After that, the storefront comes up on port 3003 from `examples/entertainment/storefront-web` and the merchant portal on port 3103 from `examples/entertainment/merchant-web`, each through `npm run dev`. The API, on port 8003, is launched with uvicorn:

```bash
uvicorn entertainment.api.main:app --app-dir examples --reload --port 8003
```